**`createMeetingCommand`: cache check and degraded mode**

`createMeetingCommand` is a TypeScript example in the distributed meeting reference of the partner-built Zoom plugin (anthropics/knowledge-work-plugins). Before contacting Zoom it looks up the caller's idempotency key and returns any cached result. It then asks the circuit breaker whether a call is allowed; if not, it queues the command on `meeting.create.delayed` for later processing and reports degraded mode.

```ts
const cached = await deps.idempotency.get(input.idempotencyKey);
if (cached) return cached;

if (!deps.breaker.canCall()) {
  // degraded mode: queue command for delayed processing
  await deps.queue.publish('meeting.create.delayed', input);
  return { accepted: true, mode: 'degraded_queued' };
}
```